A contract review slipped on Tuesday, and by Wednesday morning Jonas, a procurement specialist, had forgotten it. He also spends part of each morning telling Claude Cowork again what he was working on the day before.

The "Daily bookends" workflow in Claude Cowork connects each run to the next. The evening wrap records what got done, what slipped and what tomorrow opens with, and that wrap feeds the next morning's briefing, so carry-over items aren't dropped. Each run also reads yesterday's file, so context compounds without Jonas re-explaining it. To get this, he points Claude at a Daily folder, where briefings and wraps are written as YYYY-MM-DD.md, and tells Claude in the morning prompt that he will ask for /update, the Productivity plugin's end-of-day skill, that night.